**Our app has a language dropdown. My plan was to skip sending it, since Claude can tell from what people type. Any problem with that?**

Send it. When users pick a language at runtime, interpolate their choice into the system prompt instead of depending on Claude to infer it from the message. Claude can infer a response language, but an explicit statement is more reliable, and the system prompt holds it steady over all turns. With the Python SDK:

```python
import anthropic

client = anthropic.Anthropic()
language = "Japanese"  # the user's dropdown selection

message = client.messages.create(
    model="claude-opus-5-6",
    max_tokens=1024,
    system=f"Always respond in {language}, regardless of the language the user writes in.",
    messages=[{"role": "user", "content": "How do I reset my password?"}],
)
```